**Do I have to read the whole CSV into a string before uploading it for a Claude Managed Agents run, or is there a more Node-native way?**

You can skip that step. In the TypeScript SDK, the `file` parameter of `client.beta.files.upload` accepts a Node read stream, so `fs.createReadStream` is enough:

```typescript
import fs from "fs";

const file = await client.beta.files.upload({
  file: fs.createReadStream("data.csv"),
});
```

Order matters. Upload first, then create the session that mounts the file, because the session's `resources` entry needs the returned ID: `{ type: "file", file_id: file.id, mount_path: "/data.csv" }`. That entry goes in the `resources` array of `client.beta.sessions.create`, next to `agent` and `environment_id`.